**Matching security controls reliably**

Code that tracks a security control over time or across organizations needs a stable key, and the text fields of the Claude Compliance API's security posture response can be reworded. That holds for the value read (`current_value`) and the recommended value (`desired_state`, null if there is none for the organization). The value read is also null for manual controls, for status `not_evaluated`, and for status `not_applicable` when the control depends on another setting having a certain value. `display_name` supplies an English label. The field that stays fixed and is identical in every organization is `id`.